IAM (identity and access management) has a different reach on the two cloud platforms. On Claude Platform on AWS, a policy names a workspace's Amazon Resource Name (ARN) and grants or denies access to that one workspace. Two caveats apply there: a Claude Console session spans the whole organization, and some Console pages bypass IAM checks. On Claude Models on Google Cloud (Anthropic managed), IAM roles are granted on the Google Cloud project, so each role applies to all workspaces in that project.